**`messages` ending in the turn's complete blocks: the other model takes over**

The `messages` array decides what happens in a Resumable Messages retry on another model after a refusal (Claude API, beta header `resumption-2026-10-08`). When `messages` ends in all the complete blocks of the turn, including the ones from the refused response, the other model takes over the turn instead of starting it again. The retry's response opens with a `fallback` block. Add that response's `content` to the same `assistant` message that holds the turn's earlier blocks.